Cloudglue, the Aviary Inc. plugin for working with video collections in Claude, provides ten tools. Its Claude marketplace listing names them as `list_collections`, `list_videos`, `describe_video`, `extract_video_entities`, `get_video_metadata`, `retrieve_summaries`, `search_video_moments`, `search_video_summaries`, `segment_video_camera_shots` and `segment_video_chapters`. Together they make up the tool set of a plugin built on Cloudglue's video understanding platform.